**Recovering from a rewind you didn't want in Claude Code**

Suppose you rewind a Claude Code conversation and then realize you still needed the messages and files that went away. As of Claude Code 2.1.361 (January 6, 2027), there is a way back, provided you act right after rewinding. That release added an undo that can restore the rewound messages and files, and it is found in the `/rewind` menu.